**Deployment budget: one cap, repeated per session**

A deployment budget in Claude Managed Agents (beta) works session by session. It is the same kind of cap as a session budget, a limit on spend at public list prices, and it is applied to each session that the deployment starts. If the budget is $5 (an amount of `"500"`, since amounts are in US cents) and the deployment starts three sessions, each of the three carries a $5 cap.